If an error about thinking blocks or thinking settings on the Claude API persists and you decide to contact support, gather two items first. Copy the error message in its entirety, without shortening it. Then take the header from the response in question and send it along with the message; its name is `request-id`.